A solar installer's inspection product reads rooftop photos, tracks findings across long jobs and drafts reports. It runs on Claude Opus 4.7 with prompts refined over months, and the lead engineer fears that moving to Claude Opus 4.8 means starting over.

Claude Opus 4.8 performs well on existing Claude Opus 4.7 prompts without changes, so those prompts can be the starting point. Its particular strengths are long-horizon agentic work, knowledge work, vision and memory tasks, a close match for this product.

Upgrade time is better spent on the effort parameter, which trades capability for speed and cost. Effort is likely to matter more for Claude Opus 4.8 than for any prior Opus, and it calls for active experimentation. The engineer begins agentic jobs at `xhigh`, keeps intelligence-sensitive report drafting at `high` or above, and tries other levels to tune token usage.